**`/fork`, compaction and resumed subagents: prefix sharing in Claude Code**

`/fork` copies a Claude Code session and delivers the copy's isolation instruction as a message at the end of the copied conversation, so the prompt cache that the original conversation built stays intact. Compaction's summarization call takes the same prefix-sharing approach, reusing the start of a request that was already cached. A resumed subagent benefits too: when Claude resumes one, the first request of the resumed run can read the cache that the original run warmed.